# Key lookup by goal: Claude Desktop third-party (3P) configuration

Find the goal, then the configuration key. Everything in the two lists arrived or changed in Claude Desktop v19.9903.0 (2026-12-10) and applies to 3P deployments.

**Choosing where inference runs**

- *Claude Models on Google Cloud (Anthropic managed):* give `inferenceProvider` the value `anthropicGoogleCloud`, and supply `inferenceAnthropicGoogleCloudProjectId` and `inferenceAnthropicGoogleCloudWorkspaceId`.
- *Claude Platform on AWS:* give `inferenceProvider` the value `anthropicAws`, and supply `inferenceAnthropicAwsRegion` and `inferenceAnthropicAwsWorkspaceId`.

**Switching something off**

- *Live artifacts asking Claude:* `artifactsClaudeEnabled` set to `false`.
- *Live artifacts calling people's connectors:* `artifactsConnectorsEnabled` set to `false`.
- *Adding or picking a design system for Design and Slides:* `artifactsDesignSystemsEnabled` (beta) set to `false`.
- *Claude's memory outside Code:* an `mcp__memory` entry in `disabledBuiltinTools`. An organization that already had this entry in order to block an MCP server named `memory` got the same effect, intended or not.

**When a label on screen doesn't match the key**

Displayed names and configuration keys can differ. In v19.28495.1 (2026-12-15), some settings were relabeled in terms of tasks across the app, the Setup window and the Admin Console; Allow tasks and Task retention period are two of the new names. The keys behind them did not change, so existing configuration needed no renaming for that update.